# Troubleshooting `tools/list` in an MCP client

`tools/list` (type `ListToolsRequest`) is the Model Context Protocol (MCP) method by which a client asks a server for the tools it has. The entries below apply to schema version 2026-07-28, where the answer is a `ListToolsResult`.

**It is unclear where client metadata belongs.** The schema's example request carries it in `params._meta`:

```json
{
  "jsonrpc": "2.0",
  "id": "list-tools-example",
  "method": "tools/list",
  "params": {
    "_meta": {
      "io.modelcontextprotocol/protocolVersion": "2026-07-28",
      "io.modelcontextprotocol/clientInfo": { "name": "ExampleClient", "version": "1.0.0" },
      "io.modelcontextprotocol/clientCapabilities": {}
    }
  }
}
```

**Some expected tools are absent.** Look for `nextCursor` in the result. This optional, opaque token stands for the pagination position after the last item returned, and when it appears there may be further results that the client has not yet seen.

**The client shows an outdated list, or fetches too often.** Check `ttlMs`, the server's cache lifetime hint. With a value of 0, the response SHOULD count as stale at once, and re-fetching on every use is permitted (MAY). With a positive value, the client SHOULD regard the result as fresh for that number of milliseconds after the response arrives.

**A list fetched with one access token turns up under another.** Check `cacheScope`. When it is `"private"`, the response MAY be cached and reused only within the same authorization context, and a cache MUST NOT be shared across such contexts. The fix is a separate cache for each access token.